**Q: The GitHub repo I want in my Managed Agents session is public. Do I still need to supply a token from Go just to mount it?**

Not with version 1.72.0 or later of the Anthropic Go SDK. That release, dated 2026-09-10, added support for mounting public GitHub repositories in Managed Agents sessions without an `authorization_token`. The change was stated for public repositories only, so don't read it as covering private ones.

Version 1.72.0 of anthropic-sdk-go brought one other Managed Agents feature: auto mode tool permissions. If your Go project is pinned to 1.71.0 or earlier, upgrading to 1.72.0 gets you both additions.